For a scheduled job that collects daily Claude Code metrics under a service account, two things matter about the key it uses. The key needs organization scope, because single-workspace keys are not accepted, and it can do only what the service account itself is permitted to do. A developer's personal key follows the same pattern with that user's permissions. These rules govern how personal and service account keys authenticate to the Claude Code Analytics API, which is part of the Admin API.